The Spotify Ads API plugin's listing in the Claude marketplace names what the plugin includes. Six components appear first: Spotify Ads API Reference, account-admin, ads, assets, audiences and build-campaign. The listing also shows an agent called spotify-ads-request-builder, which translates natural-language advertising tasks into Spotify Ads API calls, and an entry named PreToolUse, described as "Runs before a tool call."